A developer runs a code-migration agent on Claude Haiku 4.5 and has added a line to the system prompt telling the model how much text it can hold at once. That line is unnecessary. Claude Haiku 4.5 has context awareness, meaning it tracks how much of its context window (its working memory, response included) remains during a conversation. The Claude API places the total in the system prompt of every request:

```xml
<budget:token_budget>200000</budget:token_budget>
```

The number matches the 200k-token window available to the request. Nothing has to be enabled, and the developer never writes this tag. Only Claude Sonnet 4.5 and Claude Haiku 4.5 receive it, both with 200k tokens; Claude Sonnet 4.5 is retired on Anthropic-operated platforms, while partner-operated platforms set their own schedules. For an explicit budget on another model, use task budgets (beta) on a model that supports them.